The plant's own quality system is untouched when a user marks a nonconformance report finished on the Claude for Manufacturing dashboard, so the skill is instructed to state that whoever owns the NCR closes the NCR itself. The decision to mark it belongs to the user. Because the page cannot be edited in place, the user currently says something like "close NCR-2026-0141"; the skill changes the row's status to `closed`, notes who asked and when, and publishes again. That is how closing works in the Quality Register.